A documentation-sync agent can't reach `api.notion.com`. The developer is puzzled, because she listed that host on the stored key's settings and expected that to open the connection.

Her key is an `environment_variable` vault credential in Claude Managed Agents (beta), where a placeholder in the sandbox is replaced by the real secret at egress. On that credential, `allowed_hosts` in `networking` controls which requests use the secret. It has no say over which requests are allowed. Whether the agent can actually reach a domain is set at the environment level.

A secret-substituted request succeeds only when both levels include the domain. Each level can do so through `unrestricted` networking or by explicitly listing the domain in `allowed_hosts`. Her credential already covers `api.notion.com`, so the fix is to allow it in the environment too.